Marta runs a two-chair hair salon and reads product news on her phone between appointments. A client mentioned that an AI assistant could now buy things on her behalf, and Marta wanted to know whether that was true, since when, and whether it would spend money without asking her.

The answer is in a Claude changelog entry dated October 21, 2026, titled "Claude Duet can now pay with Link." Link is Stripe's digital wallet, and the entry says that Claude Duet can use it to pay for purchases the user approves. The approval condition settles Marta's worry: the payments it describes are for purchases she has approved. The entry is labeled Beta, so the capability was announced as a beta feature on that date. To begin, a user connects Link to Claude Duet.